To test whether a Claude Platform workspace delivers data to your own bucket, send it Messages API test requests, free of sensitive data, using a credential for that same workspace. This is part of setting up customer-owned storage for Enterprise Frontier Safeguards (EFS), which is in beta. A 503 error may come back instead of a normal response. Retry after a minute when its code is `storage_not_ready`.